A timeout, a 429 or a 5xx status while deleting a project in claude.ai's new projects experience belongs under partial deletes and retries: some sessions may already be gone, and those stay deleted. A 409 signals something else, namely sessions that block the delete, and nothing is deleted in that case. A 403 indicates a refusal by organization settings. These are the failure cases a Claude Enterprise organization handles when it calls Delete project in the Compliance API.